# Design Note: Where Validation Sits in Two Agent Skill Workflows

Two workflows written for Agent Skills both rely on a validation script, yet they place it at different points.

## Editing: validate the result

The editing workflow is a validation loop, in which the agent checks its own work before moving on. It makes its edits and then runs:

```bash
python scripts/validate.py output/
```

On a failure, the agent reviews the error message, fixes the issues and runs validation again. It proceeds only when validation passes.

## PDF form filling: validate the plan

Form filling follows plan-validate-execute, where a structured plan is checked before the operation runs:

```markdown
## PDF form filling

1. Extract form fields: `python scripts/analyze_form.py input.pdf` → `form_fields.json`
   (lists every field name, type, and whether it's required)
2. Create `field_values.json` mapping each field name to its intended value
3. Validate: `python scripts/validate_fields.py form_fields.json field_values.json`
   (checks that every field name exists in the form, types are compatible, and
   required fields aren't missing)
4. If validation fails, revise `field_values.json` and re-validate
5. Fill the form: `python scripts/fill_form.py input.pdf field_values.json output.pdf`
```

Step 3 is the key ingredient. Its script takes two files with distinct roles: `field_values.json` is the plan, and `form_fields.json` is its source of truth. Comparing them catches unknown field names, incompatible types and missing required fields.

## Comparison

The editing validator receives `output/` after the edits have been made, and a failure leads the agent to fix the reported issues. The form validator runs before `fill_form.py` produces `output.pdf`, so a failure leads the agent to revise the plan file. Both workflows repeat validation after each correction.